One lesson on the shift from learner to trainer, including what facilitating AI fluency for colleagues involves, forms a part called Welcome. Three further lessons, dealing with use of the kit, the slide deck and facilitator guide, and the learner workbook, form a part called pK-12 Train the Trainer Kit. Those two parts make up the Claude Academy course AI Fluency for pK-12 Train the Trainer.